**Why two linked billing `403` codes share one handler**

Consider a Claude API request that uses the wrong credential and also names a customer who never linked. In the Claude Platform OAuth linked billing beta, it may come back as `user_profile_not_billable` or as `user_profile_billing_not_authorized`, because it matches causes of both. For that reason the pair belongs in the same handling path, and an unexplained refusal warrants a look at both lists of causes. When the situation is that no customer connection permits billing the named user profile, the code describing it is `user_profile_billing_not_authorized`, and its response doesn't explain why.